A developer at an aquarium-supply shop wants its inventory-reordering agent to always think on US servers, without passing a location every time a run starts. The shop's owner asks what that convenience costs.

In Claude Managed Agents, the way to do it is to pin `inference_geo` to `"us"` in the agent's model configuration. The pin sets the geography that serves model requests for sessions running that agent. It also brings the US-only price: those model requests are billed at 1.1x the standard rate, the multiplier that Messages API calls with `inference_geo: "us"` pay on Claude 4.6 and later models such as Claude Sonnet 5.6.

Since the pin belongs to the agent, every reordering session picks it up unless it is overridden at session creation. An agent with no pin follows the workspace's default inference geo on each request.